**In Slack I got a private notice starting "Claude can't work with you in this conversation: it couldn't confirm". I know the usual trick for shared channels is switching to an internal channel or a DM. Same thing here?**

No, this one is the exception. Moving to a single-workspace internal channel or a DM, or asking to have Claude turned on in a Slack Connect channel, is the usual advice when Claude Tag won't answer in a shared channel. For this notice, which only you can see, ask your admin to check its causes instead.

The admin you want is whoever manages your organization's Claude account at claude.ai. If you don't know who that is, ask the person who set Claude up in your workspace.